Dana coaches a high school debate team and has a tournament three states away next month. She already plans the trip in conversation with Claude, and she would like to look for a rental car in the same place instead of opening another browser tab.

The Claude marketplace on claude.com lists a plugin called Turo, described as "Search Turo car rentals." It lets a user search Turo's inventory from within Claude. The cars in that inventory are offered by Turo's community of hosts, and the listing says users can "find any car you want, wherever you want it, from a vibrant community of trusted hosts."

To use it, Dana opens the Turo page at claude.com/marketplace/plugins/turo and selects "Add to Claude," a link that opens in a new tab. She can then search Turo's cars with Claude.